**Calling a launcher once for every claimed session**

To give each session its own self-hosted sandbox in Claude Managed Agents (beta), a Python host process authenticates with the environment key, iterates over claimed work, and invokes a launcher per item. The key comes from `ANTHROPIC_ENVIRONMENT_KEY` and the environment ID from `ANTHROPIC_ENVIRONMENT_ID`. The key remains on the host and never enters a sandbox. Making the stop call is left to the sandbox that was launched, which the host signals with `auto_stop=False`. The iterator is `client.beta.environments.work.poller()`:

```python
async with AsyncAnthropic(auth_token=environment_key) as client:
    async for work in client.beta.environments.work.poller(environment_id=environment_id, environment_key=environment_key, auto_stop=False):
        await launch_container(work)  # your launcher
```